`browser.toJSON()` gives the serialized form of a browser toolset instance in the Claude TypeScript SDK, where the toolset class is in beta. When you write your own loop instead of using the SDK's tool runner, this is the value that goes in the `tools` array of the request. Python differs: there the instance itself is passed, as `tools=[browser]`.

```typescript
const response = await client.beta.messages.create({
  model: "claude-opus-5-6",
  max_tokens: 1024,
  tools: [browser.toJSON()],
  messages
});
```